**Q: If I ask Claude to set up the Eval-Driven Agent Development workshop repo, it checks my tools but doesn't create the agent yet, right?**

Yes. The CLAUDE.md file of this workshop, in anthropics/cwc-workshops, tells Claude that setup means confirming the prerequisites are met, and it says "Do not deploy the resources yet." There are four prerequisites: Node.js 22 or later, the `ant` CLI 1.6.0 or later, Docker, and `ANTHROPIC_API_KEY` set in the environment.

When something is missing, Claude is told to offer to install it. Docker is handled differently: Claude is to point the user to the installation website. The README gives these commands for checking an install:

```bash
node --version    # should be v22.x or higher
ant --version
docker ps         # should not error
```